**Field reference: `issuer_url`, `audiences`, `roles`**

In a self-hosted Claude Managed Agents settings file, each `auth.issuers` entry describes one identity provider for single sign-on.

* `issuer_url` has to equal the `iss` claim in your tokens.
* `audiences` holds the values that a token's `aud` claim can carry, for example `api://cma-server`.
* `roles` maps a group to one of `admin`, `developer`, or `user`. If several entries match, the highest role wins.

```yaml
issuer_url: https://login.example.com/oauth2/default
audiences: [api://cma-server]
roles:
  - group: cma-admins
    role: admin
```